Priya changes her Model Context Protocol (MCP) server several times a day, and after each build she opens a browser client, connects by hand and clicks around to confirm that the tools still appear. She wants her build pipeline to make that check with nobody at the keyboard.

The MCP Inspector has a CLI client for this, turned on with `--cli`. Each run connects to the server, invokes the single request named with `--method`, prints the result and exits. Because the process finishes by itself, it suits CI pipelines, shell one-liners, and coding agents that need to verify a server change immediately.

```bash
npx @modelcontextprotocol/inspector --cli node build/index.js --method tools/list
```

Here `node build/index.js` is the server command to spawn, and `tools/list` is the one request. A second request takes a second run.